**Q: Why is the Claude apps gateway's internal ALB IPv4-only in the Terraform example? Switching it to dual-stack seems harmless.**

It isn't harmless. The Claude apps gateway AWS Terraform module (`examples/gateway/aws/terraform` in anthropics/claude-code) makes the Application Load Balancer internal and sets:

```hcl
ip_address_type = "ipv4"
```

The reason is that a dual-stack internal ALB publishes AAAA records in a public address range. The Claude Code CLI's `/login` command performs a private-network check, and that check rejects those public-range records. Keeping the ALB on IPv4 avoids publishing them, so changing it to dual-stack would run into the `/login` rejection.